**Q: Writing my own tool loop for Claude in Python. Exit condition?**

Check `stop_reason` on each response. While it equals `"tool_use"`, Claude wants a tool run: execute it, add the result to the history and call `client.messages.create` again. Any other value ends the loop. With the Anthropic Python SDK, where `run_tool` is your own function and `response` holds the first reply:

```python
while response.stop_reason == "tool_use":
    tool_results = []
    for block in response.content:
        if block.type == "tool_use":
            result = run_tool(block.name, block.input)
            tool_results.append({
                "type": "tool_result",
                "tool_use_id": block.id,
                "content": json.dumps(result),
            })
    messages.append({"role": "assistant", "content": response.content})
    messages.append({"role": "user", "content": tool_results})
    response = client.messages.create(
        model="claude-opus-5-6",
        max_tokens=1024,
        tools=tools,
        messages=messages,
    )
```

Reassigning `response` at the bottom gives the condition a fresh value to test.